When a component or the whole app is torn down in a Zoom Meeting SDK Electron integration, its listeners and subscriptions should be removed, and leaving a meeting should include a clean release of SDK resources. Ahead of any release update, the quarterly version enforcement windows need another look. The Zoom plugin in the anthropics/knowledge-work-plugins GitHub repository groups these items under cleanup and upgrade posture in its Meeting SDK Electron 5-Minute Preflight Runbook.